**Finding Cowork workspace logs on a Mac**

An administrator searching `~/Library/Logs/Claude` for newly written Cowork workspace logs on a Mac would be checking the old location if the third-party (3P) deployment runs Claude Desktop v2.110.0. The 2026-09-15 release redirected those files, along with other native logs, so that they sit beside the deployment's remaining logs. Their destination became `~/Library/Logs/Claude-3p`.